**Spans print locally, but my observability platform shows nothing for Claude. Which part is responsible?**

*The console output looks right. Is the Anthropic SDK failing to upload?*

Uploading isn't the SDK's role. In Anthropic SDK OpenTelemetry tracing, the work is split in two. The SDK emits spans inside your application, and your application's OpenTelemetry exporter carries them to the observability platform. Spans in your terminal mean that the SDK's half works and that a console exporter, which prints spans, is receiving them. To get them into your platform, swap the console exporter for an OTLP exporter that points to that platform. The exporter is configured on the OpenTelemetry side of your application, through the tracer provider that you register, so your Anthropic SDK calls stay the same.